# Worked Example: Finishing an OAuth Feature with `/feature-dev`

The README of Anthropic's Feature Development Plugin illustrates its 7-phase workflow with an OAuth feature, started by this command:

```bash
/feature-dev Add user authentication with OAuth
```

By the end of Phase 4 the developer has been asked which architecture to use. Phase 5 (Implementation) still starts only after the developer gives explicit approval.

When the feature is built, Phase 6 (Quality Review) consolidates the findings of its `code-reviewer` agents and identifies the highest-severity issues. The README's example output reads:

```
Code Review Results:

High Priority Issues:
1. Missing error handling in OAuth callback (src/auth/oauth.ts:67)
2. Memory leak: OAuth state not cleaned up (src/auth/oauth.ts:89)

Medium Priority:
1. Could simplify token refresh logic (src/auth/oauth.ts:120)
2. Consider extracting OAuth config validation

All tests pass. Code follows project conventions.

What would you like to do?
```

The developer has three possible answers: fix now, fix later, or proceed as-is. The workflow addresses the issues based on the answer given.

Phase 7 (Summary) closes the run by documenting what was accomplished, and it marks every todo complete. Its report has four parts. In the example, what was built includes an OAuth provider abstraction supporting Google and GitHub. The key decisions include "Added OAuth state to prevent CSRF". The files modified include `src/auth/OAuthProvider.ts` (new) and `src/routes/auth.ts`. The suggested next steps include adding tests for OAuth flows and updating documentation.